**Gateway is up, but developers can't sign in to it**

*Our Claude apps gateway is running on Google Cloud. I assumed developers could just run `/login` in Claude Code now, but they can't reach it. What's left to do?*

A running gateway isn't enough, because developers can't reach it from `/login` until the gateway URL is on their machines. You deliver it through Claude Code's managed settings. Deploy the full managed settings snippet for the gateway to each device via MDM (mobile device management), and make sure it includes all of these:

- `forceLoginMethod`
- `forceLoginGatewayUrl`
- the `parentSettingsBehavior: "merge"` opt-in

This step is the same whether the gateway runs on Cloud Run or on GKE, and it has to reach every developer device that should sign in through the gateway.